A QA lead who spent years signing off releases stage by stage now faces a different worry. Her team is about to swap the model behind its coding agent and has rewritten a key prompt, and she cannot tell whether the agent's work will be as good afterward. Anthropic's AI-native SDLC playbook points her to evals, which it calls the AI-native equivalent of stage-gate QA. In practice, this is a suite that runs whenever the agent's configuration changes. After a new model is swapped in or a prompt is rewritten, the suite shows whether the agent still does the work to the same standard. Running on every change is not the only option: the playbook notes that, depending on the use case, some teams may prefer to run evals offline on a set cadence instead.